**Giving a deploy pipeline an identity of its own**

A CI job or backend service that calls the Claude API needs credentials, and tying those to one employee's account makes the automation depend on that person. A Claude Console organization can instead include a member that isn't a human, assign it an organization role and workspace roles just as it would for a teammate, and issue credentials to it. This kind of member is called a service account. Admins create one through the Admin API using an `org:admin` OAuth token; an Admin API key won't work for it.